**Should my Claude API federation rule wildcard all IAM roles?**

*To save time I was going to set `subject_prefix` to `arn:aws:iam::123456789012:role/*` and be done. We only have one role calling Claude, though. Fine?*

With one calling role, match its exact ARN instead. An Anthropic federation rule for Workload Identity Federation (WIF) on AWS should be as specific as the workload allows. For a role called `inference-worker`, set `subject_prefix` to `arn:aws:iam::123456789012:role/inference-worker`, which is the ARN that the AWS STS token carries in its `sub` claim. A broader value such as `arn:aws:iam::123456789012:role/*` is appropriate only when multiple IAM roles should map to the same Anthropic service account. Your setup doesn't meet that condition, so keep the rule on the single role.